Reaching PitchBook, FactSet, Morningstar, Moody's, LSEG, S&P Global, Daloopa, Aiera, MT Newswires, Chronograph, or Egnyte from Cowork is possible through MCP (Model Context Protocol) connectors for third-party financial data providers. Installing a connector does not guarantee access, since the provider may require its own subscription or API key. In the financial services plugin set, these connectors ship with the core plugin, which is named financial analysis.